`anthropic-beta` and `x-api-key` are the two headers that a Claude Tag API request depends on. The API is in beta and limited to Claude Enterprise organizations. The first header opts in to the beta, and the second holds an Enterprise Admin API key that identifies the caller:

```text
anthropic-beta: experimental-claude-tag-2026-10-21
x-api-key: <your Enterprise Admin API key>
```

They fail differently. Leave out the beta header and every endpoint returns `404`. Leave out `x-api-key`, or send a key the API doesn't recognize, and the response is `401`.